**Which client-side conveniences avoid the beta label**

Only three of the SDK-side features discussed here are free of a beta label for a Claude application on a Google Cloud project: typed structured output helpers, SDK tracing and SDK middleware. Adopting the tool runner or its compaction helper means depending on beta functionality. That is equally true of client-side fallback, client-side MCP helpers, memory tool helpers, and the SDK toolsets for browser and computer use. These statuses are the ones that hold on Claude Models on Google Cloud (Anthropic managed), where Anthropic runs the Claude API.